**Claude Desktop 19.9903.0 and unpinned marketplaces**

Claude Desktop 19.9903.0 changed how some unpinned plugin marketplace entries behave on 3P. Earlier versions treated these `"auto_install"` or `"required"` entries as `"available"` until pinned: a Git entry with no credential or a `url` entry on your organization's own server, and a `github` entry without `ref` for one of Anthropic's four pin-optional marketplaces. Once a device updates, such an entry begins installing its plugins. Set `installationPreference` to `"available"` before devices update to keep them optional, or add a pin (a full commit SHA in `ref`, or `manifestSha256`) to install a single version.